**Q: I have an app idea and barely any programming background. Are there builders that use Claude where I can just describe what I want?**

Several app-building platforms appear in the Powered by Claude directory on claude.com. Anything is a conversational coding platform that turns plain English into production-ready apps, handling mobile, web, design, AI, backend, databases, auth, hosting and payments. Bolt.new creates apps and websites through AI chat. Bubble combines AI with visual development so that anyone can launch web and mobile apps without code. Base44 is described in terms of organizations: it enables them to rapidly build secure, AI-powered web applications while maintaining scalability, security and control.